**`oidc.userinfo_fallback` (Claude apps gateway)**

`userinfo_fallback` is an optional field in `gateway.yaml` with the default `false`. When it is on and the OpenID Connect id_token omits the user's email or groups, the Claude apps gateway fetches them from the identity provider's `/userinfo` endpoint. It is needed for Keycloak lightweight access tokens, the Okta org server and ADFS minimal tokens. The id_token stays authoritative, and userinfo only fills gaps.

```yaml
oidc:
  userinfo_fallback: true
```